**Q: I keep asking Claude to "reply only in JSON with these keys." Is there a proper way to make it stick to a shape I define?**

Yes. The Claude API has a feature called structured outputs. You send a JSON schema along with your request, and Claude's response follows that schema. A JSON schema is a description of the JSON you expect: which fields exist and what type each one holds. With this feature the shape is part of the request itself, so you are not limited to describing the keys in prose. In the Anthropic Python SDK, you can express the schema as a Pydantic `BaseModel` class and pass it as the `output_format` argument of `client.messages.parse()`. The model you call has to support the feature, and `claude-opus-5-6` is one that does.